# Design note: three layers of configuration around Claude Code cloud sessions

An organization adopting Claude Code cloud sessions (Pro, Max, Ultra, and Team plans, or Enterprise seats that include Claude Code) has three separate questions to settle: how a repository prepares itself, where policy comes from, and whose infrastructure does the work.

## Repository setup: SessionStart hooks

A SessionStart hook is setup committed to the repository. It runs in local sessions and in cloud sessions, each time a session starts or resumes. Two gaps affect the design:

* In an Anthropic-hosted environment, a session with several repositories loads no hooks from any repository's `.claude/settings.json`.
* A cloud thread in a project doesn't run hooks from a repository's `.claude/settings.json`.

For both cases in an Anthropic-hosted environment, dependency installation belongs in the environment's setup script, which runs before Claude starts working.

## Organization policy: server-managed settings

Server-managed settings are organization policy, and they are delivered from the admin console. That origin separates them from hooks, which arrive with the repository's files.

## Infrastructure: self-hosted environments

A self-hosted environment runs cloud sessions on the organization's own infrastructure. Picking it changes the fallback for project threads: there, the replacement for a repository hook is a hook in the runner host's settings.

## Summary

| Concern | Feature | Where it comes from |
|---|---|---|
| Per-repository setup | SessionStart hooks | Committed to the repository |
| Organization policy | Server-managed settings | The admin console |
| Running cloud sessions on your own infrastructure | Self-hosted environments | The organization's infrastructure |